Claude Tag and Claude Code have separate roles in Mid-Ohio Food Collective's engineering workflow, according to Anthropic's case study. Engineers brief Claude Tag in Slack; it works through the FreshTrak codebase, opens a pull request and takes the team through rounds of review before anything reaches the CI/CD pipeline. Claude Code is used for larger refactors, migrations and multi-service changes. Nothing merges without a human engineer's approval, passing automated tests, and at least one round of Claude-assisted code review on the pull request.